**Image and PDF tokenization on the Claude API**

Image and PDF tokenization on the Claude API is based on pixel area, at roughly one token for each 28×28 patch. Cost therefore follows resolution and has no relation to how much useful information the picture or page holds. In the Claude Cookbook's cost optimization guide of August 9, 2026, a request with a 2048×1536 photo and a short prompt counted 4,088 tokens, while the same photo at 960×720 counted 928 tokens. The content was identical and only the pixel count changed.